When a knockoff or copycat appears, an IP team may need to judge whether its rights are being infringed, whether it could itself be the infringer, and whether and how to pursue the matter. For those situations, Anthropic's claude-for-legal repository on GitHub offers a skill that covers trademark, copyright, patent and trade secret questions. What comes back is a list of flagged factors pointing in each direction, never a finding. That skill is infringement-triage, found in the ip-legal plugin (the IP Counsel Plugin).